**`server_info` on `ServerConfig` (Rust, `rmcp`)**

`server_info` is the field of `ServerConfig` that holds the name and version of a Rust Model Context Protocol (MCP) server. It should be assigned inside `get_info`, the `ServerHandler` method that returns the config. Leaving it unset has a visible effect: the server then reports the name and version of the `rmcp` crate in place of its own. The weather server in the MCP tutorial (revision 2026-07-28) sets it this way:

```rust
let mut info = ServerConfig::default();
info.server_info = Implementation::new("weather", "1.0.0");
```